Only two actions move a formerly used Amazon S3 bucket out of its post-use state in the Enterprise Frontier Safeguards (EFS) beta: removing its storage destination through a delete, or choosing the bucket for a workspace once more. Time passing changes nothing. Claude Platform on AWS takes away the first option after any workspace has used the destination, which means customers there should expect to retain the bucket, with Anthropic's access intact. The Claude Console labels this state of customer-owned storage **Draining**.